Legora, a legal work platform powered by Claude, lists four capabilities on the Claude Marketplace under the heading "What you can do." They appear in this order: legal research, contract review, due diligence, and drafting. Each of the four comes with a one-sentence description in the listing of what the user does and what the platform returns.